Merge conflicts between hand-written patches and a code generator's changes are a risk for anyone who edits the Anthropic SDK for Java. They can arise because most of the code in the anthropics/anthropic-sdk-java repository is generated. A manual edit is not lost when the code is generated again, since modifications persist from one generation to the next, but it may conflict with what the generator changes.